Getting an AI code review of a diff file in Claude Code can take one plain-language request to Claude: "run optibot review on this diff file". A branch comparison can be requested with "use optibot to compare my branch against main", and a look at local work with "review my changes with optibot". All three are example prompts for the Optibot Code Review plugin, which is operated through natural-language requests.